**Q: What can I actually ask the Klaviyo plugin for Claude?**

The Klaviyo plugin's listing in the Claude marketplace names four kinds of request: performance summaries, content and copy, optimization opportunities, and profile insights. A user could, for example, ask for a summary of performance in one message and request copy in the next. The listing also makes a claim about how the answers are grounded, stating that "AI responds with the full context of your Klaviyo data." That statement is the listing's own description of the plugin, and it sits beside the tagline "Report, strategize & create with real-time Klaviyo data".